**Why are there two Bedrock guides for Enterprise Frontier Safeguards?**

*Beginner here. One is about setting up EFS on Amazon Bedrock and another has "Offer" in the title. Which is mine?*

It depends on who EFS is for. An organization adopting Enterprise Frontier Safeguards (EFS) for its own use on Amazon Bedrock follows the setup page, which leads to [AWS's setup guide](https://docs.aws.amazon.com/bedrock/latest/userguide/anthropic-efs-enterprise-data-controls.html); access and setup for this beta go through AWS, not the Claude Console. A company that wants to make EFS available to its own customers follows "Offer Enterprise Frontier Safeguards on Amazon Bedrock". That guide replaces the setup page for this purpose, so use it instead of the setup page when your customers are the ones receiving EFS.